**Nothing removed now, nothing restored from before**

A blocked delete in the new projects experience leaves the project as that request found it: the Claude Compliance API removes nothing, and sessions that a previous request already deleted do not come back. The block arises when the session count exceeds 5,000, when a chat is connected to the owner's computer, or when the project holds a session beyond this endpoint's reach (a computer-connected thread, or a thread session owned or started by another user, for example). The response is a 409 saying the project "has sessions attached to it that this API cannot delete."